**The limits of `relay authenticated`**

The `relay authenticated` line in the tunnel client's log of a Claude Enterprise MCP tunnel shows that Anthropic accepted the connect token. It is not evidence that the tunnel domain is right or that the certificate is right. The only check that proves those two things is a real tool call, in which a member of the organization asks Claude to use a tool from a connector that points at the tunnel.